The **Expected audience** shows up on the **Client authentication** tab after you click **Save** on the signed-JWT settings of an app for signing in with Claude (beta). It is the value that your identity provider has to place in the `aud` claim of client assertions, the JWTs with which your back end authenticates the app. The claim must match it exactly.